**Q: Ever since I moved Claude Code into tmux, Shift+Enter sends my message and I've lost the desktop popups. Is there one config that handles both?**

Yes. Both symptoms are the default when Claude Code runs inside tmux: Shift+Enter submits where you wanted a newline, and desktop notifications never reach the outer terminal. Add four lines to `~/.tmux.conf`:

```bash
set -g allow-passthrough on
set -g focus-events on
set -s extended-keys on
set -as terminal-features 'xterm*:extkeys'
```

Load them into the running tmux server with `tmux source-file ~/.tmux.conf`. For Shift+Enter, also detach, attach again, and restart Claude Code; notifications need the restart as well. Note that `allow-passthrough` doesn't exist in tmux older than 3.3.